To switch off one of Claude's Google Calendar tools entirely, set it to **Blocked**. To let Claude use a tool with no prompt, choose **Always allow**, which lasts until you return the tool to **Needs approval**, the starting value for tools that make changes. (On Team and Enterprise plans, Claude may ask anyway.) All three options are under **Tool permissions**, reached by selecting **Google Calendar** in your connectors list at claude.ai/customize/connectors/yours. Needs approval doesn't always produce a prompt if the conversation's permission mode is **Auto**.